How many events should make a Go program quit reading a Claude Managed Agents session stream? Two: the session terminated, or it went idle for a reason that does not call for client action. In the Anthropic Go SDK's beta namespace these arrive as `anthropic.BetaManagedAgentsSessionStatusTerminatedEvent` and `anthropic.BetaManagedAgentsSessionStatusIdleEvent`. An idle event whose stop reason type is `"requires_action"` is the exception and keeps the loop alive.

```go
func finished(e anthropic.BetaManagedAgentsStreamSessionEventsUnion) bool {
    switch event := e.AsAny().(type) {
    case anthropic.BetaManagedAgentsSessionStatusTerminatedEvent:
        return true
    case anthropic.BetaManagedAgentsSessionStatusIdleEvent:
        return event.StopReason.Type != "requires_action"
    }
    return false
}
```

The helper name `finished` is your own, not part of the SDK.